**Organization-wide access of the project tag scopes**

The project tag scopes let a Claude Admin API key read and set tags on projects throughout its organization, and private projects are part of that reach. The exception is any project that returns a `404` error. The rule in claude.ai is tighter: there, setting a project's tags is limited to people who can edit that project. Project tags in the Admin API are in beta.